Resuming a chat once the Claude API has summarized its first exchange means rebuilding the message list in a fixed order. The summary leads, the turn that was withheld from summarizing comes second, and the user's fresh question closes the list. In the Python SDK (compaction beta, header `compact-2026-09-04`), with `history[2:]` holding the withheld turn, the leading entry takes the `assistant` role and its content is the compaction block from `summary.content`:

```python
messages = [
    {"role": "assistant", "content": summary.content},
    *history[2:],
    {"role": "user", "content": "What is left before launch?"},
]
```